An Amazon Bedrock session in Claude Code that uses AWS SDK endpoint variables to send traffic outside Bedrock's own service still counts as `"bedrock"`, not `"customEndpoint"`, in the managed provider list. To be admitted, its endpoint value must be the same as one an administrator set in a managed `env` block, known as a pin. Three variables fall under this check: `AWS_ENDPOINT_URL_BEDROCK_RUNTIME`, `AWS_ENDPOINT_URL_BEDROCK`, and `AWS_ENDPOINT_URL`. The setting that enforces it is `allowedProviders`, available in Claude Code v2.1.285 or later.